**Q: So if a worker disproves the goal in a math-proof siege run, the whole thing stops there. Have I got that right?**

Only in one case. In `/math-proof:siege`, a REFUTED `[GOAL]` line in the judge's claims ledger ends the run only when the problem itself posed that claim. If you ask whether a specific statement holds and the workers disprove it, that refutation can be the run's verdict.

An open-ended task is handled differently. Suppose you asked the skill to strengthen a given work, and the judge chose its own goal in round 1. A refutation of that goal means the judge replaces it with a new one and the run continues.